**Message thread retention runs from last use**

Message threads, in beta on the Claude Messages API, hold three things between turns: the conversation, the system prompt and the tools. The retention limit on these contents is measured from the thread's last use, and the API deletes them no more than 1 hour after that moment. The hour is an upper bound on how long the data is kept. If the API can no longer continue a thread, a continue request returns a 404 error with the code `thread_not_found`.